**Q: My MCP server is connected and its tools show up as `mcp__reports__v2__get_totals` and so on. I put `mcp__reports` in my Claude Code subagent's `tools` list, but the subagent doesn't get them. Why?**

That entry points at the wrong server. `mcp__reports` names a server called `reports`, while your tool names spell the server as `reports__v2`, so the subagent receives none of the `reports__v2` tools. If it's the only entry and nothing matches it, you get the "would be spawned with zero tools" refusal.

Build the entry from `mcp__`, the server's whole name as it appears in its tool names, and `__*`:

```text
mcp__reports__v2__*
```

Whenever an entry for a connected server fails to match, check it against the spelling in that server's tool names.